**`external_key_ids`**

`external_key_ids` is an optional array of strings in Anthropic's Compliance API. It sits inside the `external_key` field of an `org_workspace_policy_updated` activity, returned by `GET /v1/compliance/activities`, when that field's `type` is `required_specific`. The array gives, in order, the tagged IDs of the customer-managed keys not bound to a user profile that a Workspace may use.

```json
"external_key": {
  "type": "required_specific",
  "external_key_ids": ["<tagged key ID>", "<tagged key ID>"]
}
```

The strings in angle brackets are placeholders.